**Four common questions about `input_examples` in Claude tool definitions**

*What is the field for?*
A tool definition tells Claude what a tool does and which inputs it takes. The optional `input_examples` field adds concrete, valid inputs to that definition, so that Claude can see how to use the tool more effectively. It pays off most on complex tools: those with nested objects, optional parameters, or inputs whose format matters.

*Where do the examples go once the request is sent?*
The Claude API puts them into the prompt alongside the tool's schema. There they act as patterns for a well-formed call. They indicate when an optional parameter belongs in the call, which formats to write values in, and how to lay out a complex input.

*Can every tool carry them?*
No. Any user-defined tool, meaning one whose name, description and schema you write yourself, accepts `input_examples`. Anthropic-schema client tools, which are declared by a date-versioned `type`, are a mixed group: some accept the field and others don't. The tool reference's table of tool definition properties has an `input_examples` row that shows which kinds of tools take it.

*Are they free?*
They cost input tokens, because they become part of the prompt. One example that holds a few flat values adds about 100 tokens, and one that contains nested objects adds about 200. By those figures, four flat examples come to roughly 400 extra input tokens and four nested ones to roughly 800. The nested-input tools that gain the most from examples are also the ones whose examples are the most expensive.